**`HuggingFaceEmbedding` in the multi-document agents recipe**

`HuggingFaceEmbedding` is the LlamaIndex class that supplies embeddings in the Claude Cookbook recipe "Multi-document agents", published March 2, 2024. The Python notebook loads the Hugging Face model `BAAI/bge-base-en-v1.5` through it:

```python
from llama_index.embeddings.huggingface import HuggingFaceEmbedding

embed_model = HuggingFaceEmbedding(model_name="BAAI/bge-base-en-v1.5")
```

Claude does not produce the embeddings in this recipe. Claude Opus 5.5 serves as the LLM, while the Hugging Face model handles the embedding side of the retrieval-augmented generation pipeline.